The shopping agent in Claude for commerce, an open-source blueprint for commerce agents on Claude, is grounded in tool results. It states products, prices, availability, and store terms only from results that tools returned in the conversation. Its cart writes are restricted too: they accept a product ID only if a catalog or order tool returned that ID in the same session.